**Q: My colleague's notes list two storage settings for Enterprise Frontier Safeguards, but my screen only has Sealed Safety Data storage. Save with what I've got?**

Don't save yet. If the Claude Console isn't showing **Safety Case and Transcript storage** while you turn on Enterprise Frontier Safeguards (EFS, in beta), contact your Anthropic account team before saving. On Claude Models on Google Cloud (Anthropic managed), your bucket is supposed to be selected under both settings.

A related snag has the same remedy. Should the Console refuse your bucket during storage selection, talk to the account team before you connect another bucket in its place.